A trade journalist covering customer service wants a quote that shows, in everyday terms, what fans used to go through to get routine help with a ticket. Timothy Addison, Engineering Org Chief of Staff at StubHub, supplied one in Anthropic's case study on the live event marketplace. Speaking of StubHub's chatbot, which is powered by Claude, he said: "Our chatbot helps customers track orders, get event updates, and access tickets before events. These tasks previously took 20 minutes and required multiple calls." The quote gives the journalist the three tasks that the chatbot handles and two measures of the old burden, the 20 minutes and the repeat calls. Both measures are Addison's own account and should be attributed to him.